The owner of a subtitle-adaptation service wants a smaller monthly bill but refuses to shorten the film scripts it sends or the output it allows. The service uses Claude Fable 5.1, with 20 million input tokens and 4 million output tokens a month.

Claude Fable 5.2, the current Fable model, fits. Its base price is $8 per million input tokens and $40 per million output tokens, against $10 and $50 on Claude Fable 5.1. At base prices the monthly total falls from $400 ($200 input, $200 output) to $320 ($160 plus $160) for the same token counts.

The headline specifications match: each model has a 1M-token context window, 128K max output, always-on adaptive thinking, a default effort of `high` and a June 2026 reliable knowledge cutoff. Anthropic's migration guide covers what does change between the two.